Writing your own self-hosted worker for Claude Managed Agents (beta) is generally a way to gain more control than the ready-made `ant` CLI and SDK workers provide. For one group, it is the prescribed route: anyone using Claude Models on Google Cloud (Anthropic managed) should build a worker in place of the CLI or SDK option.